If Claude Code's `installed_plugins.json` is invalid JSON, or holds something other than a list of plugins, it can no longer tell Claude Code what you installed. A kept file following the pattern `installed_plugins.unreadable.<date>.<hash>.kept` then shows what the old file recorded. While that file stays next to `installed_plugins.json`, running `claude plugin list` shows its path together with the note `installed_plugins.json could not be read and was rebuilt`.